Operators of an electric-bus depot use an agent that plans overnight charging, and they want a sentence of explanation before each call to the charger-status tool. The developer wonders whether a note per call can be requested, and whether it can be relied on.

It can be requested. Progress updates are Claude's short notes between tool calls, and a system prompt on the Messages API can ask for one before every call. In the Python SDK with `claude-opus-5-5`:

```python
thinking={"type": "adaptive", "display": "updates"},
betas=["thinking-display-updates-2026-08-18"],
system="Before each tool call, say what you found and what comes next.",
```

The `"updates"` display value is in beta, hence the `betas` entry on each request.

It can't be assumed, though. Even with that prompt, Claude Opus 5.5 may skip an update or write a short remark as a text block. The depot's interface should cope with a tool call that has no note and should display text blocks too.